**Q: In Zoom's task-manager-sample, where does a new task get created?**

Creation happens in the handler for the `bot_notification` event. The Zoom plugin's Team Chat samples reference shows the bot checking whether the command text in `cmd` starts with `create task`. If it does, `parseTaskCommand(cmd)` turns the command into task data, `db.createTask(taskData)` stores it, and `sendTaskCreatedMessage` replies in Team Chat with the new task. This is the only one of the sample's four CRUD operations (create, read, update, delete) shown under `bot_notification`.

```javascript
case 'bot_notification': {
  if (cmd.startsWith('create task')) {
    const taskData = parseTaskCommand(cmd);
    const task = await db.createTask(taskData);
    await sendTaskCreatedMessage(toJid, accountId, task);
  }
}
```